# Code review: a per-user spend summary in Python

This function summarizes parsed rows from the Claude API's beta Get Cost By Dimension endpoint (`GET /v1/organizations/analytics/cost`), requested with `group_by[]=actor` and `group_by[]=cost_type`.

```python
def summarize(rows):
    totals = {}
    for row in rows:
        actor = row["group"]["actor"]
        if actor is None or actor["type"] != "user_actor":
            continue
        if actor["deleted"]:
            continue
        entry = totals.setdefault(actor["user_id"], {"usd": 0, "requests": 0})
        entry["usd"] += row["cost"]["amount"]
        entry["requests"] += row["cost"]["requests"]
    return totals
```

**The amount has the wrong type and the wrong unit.** `cost.amount` is a string, so the addition fails. It is also expressed in fractional cents, not dollars. Use `Decimal(row["cost"]["amount"]) / 100`, with `Decimal` imported from `decimal`. Please confirm which figure the report wants: `amount` is post-discount and pre-credit, while `list_amount` is the pre-discount list price in the same unit. Naming the total `usd` is accurate for now because `currency` is currently always `"USD"`.

**The request count is null in this query.** `cost.requests` normally gives the number of API requests in the row's scope, but it is null whenever `group_by` includes `cost_type` or `token_type`, since the count has no per-component attribution. Read it from the ungrouped response instead. Note also that for sandbox or code-execution events the field counts execution spans rather than HTTP requests, and those rows show `product: null`.

**Skipping deleted users drops real spend.** `deleted` is true when the account has been deleted, and also when the person is no longer a member of the organization or its associated organizations, for example after being removed or deprovisioned through the identity provider. The `user_id` stays populated for reconciliation, so remove that `continue` and keep the rows.